Amazon Bedrock's model customization and prompt management capabilities were essential for Aura Intelligence's role mapping project, according to Anthropic's case study. Bedrock allowed Aura to fine-tune foundation models on its proprietary datasets without managing additional machine learning infrastructure. Aura technical leader Setareh Lotfi described the geographic scope of the work: "We do classifications across locations—from different metropolitans to different zip codes. Tying it down to smaller data subsets for user interaction has been crucial."